**Data residency routing in the Zoom REST API**

For data residency compliance, a Zoom integration can send its REST requests to the user's data region instead of the global host. This step is optional, according to the Zoom Plugin for Claude, since `https://api.zoom.us` works for every user regardless of region and regional URLs exist for compliance. The region comes from the OAuth token response, in a field named `api_url`, with a value such as `"api_url": "https://api-eu.zoom.us"`. Adding `/v2/` to that value gives the regional base URL.